**The one way an existing history entry can change**

Editing a memory in a Claude API memory store (beta) does not rewrite what its history already says. The edit produces an additional entry, and the earlier entries keep their recorded state. These entries are memory versions (`BetaManagedAgentsMemoryVersion` objects), and there is a single exception to their being fixed: a version can still be changed by redaction, and by nothing else.